**Q: I logged in without any errors, yet the MCP Registry tells me "You do not have permission to publish this server". It's my own server! Why would I lack permission?**

This error means that the authentication method you used doesn't match the namespace format of your server's name. The namespace is the prefix of the `name` value in `server.json`, such as `io.github.my-username` in `io.github.my-username/weather`, and the Registry verifies that you control it.

Compare how you logged in with how the server is named. After `mcp-publisher login github`, for example, the name has to start with `io.github.your-username/`. A custom domain as the prefix is enabled by DNS authentication. Bring the name and the method into line, then run `mcp-publisher publish` again. The MCP Registry is currently in preview.